Mei discovers that a teammate pasted the secret for their Anthropic organization's callback endpoint into a shared chat channel while debugging. She wants a fresh one, and her first idea is to delete the endpoint and register it again from scratch.

The Anthropic Python SDK has a dedicated beta method instead. `client.beta.organization.webhooks.regenerate_signing_secret(webhook_endpoint_id)` regenerates the signing secret of an existing organization webhook endpoint. It takes the endpoint's ID as its only argument, sends POST /v1/organizations/webhooks/{webhook_endpoint_id}/regenerate_signing_secret, and returns a `BetaOrganizationWebhookEndpointSigningSecret`.

```python
secret = client.beta.organization.webhooks.regenerate_signing_secret(
    webhook_endpoint_id
)
```

Mei runs it with her SDK client as `client` and the affected endpoint's ID in `webhook_endpoint_id`.